The Claude Files API stores a file that you upload once so that Messages API requests can use it later. Each uploaded file receives an identifier, and a content block in a message points to the file through its `file_id` field. Because the request carries only that reference, the same file does not have to be uploaded again for every API call that needs it.